**Small-model calls on platforms with their own ids (commerce-agents)**

The Claude Code CLI, which the commerce-agents Agent SDK runtimes launch, makes some small-model calls, and a cloud platform may need a different model id for them. Anthropic's deployment guide points readers to Claude Code's documentation for the platform environment variables, since Claude Code owns them. For this particular case, the guide says to put the platform's id in `ANTHROPIC_DEFAULT_HAIKU_MODEL`.

```python
from merchant_agent_sdk import make_options

options, toolset = make_options()
options.env.update({"ANTHROPIC_DEFAULT_HAIKU_MODEL": "your-platform-model-id"})
```